**Q: How are the three tiers laid out in the math teacher plan from `k12-lesson-differentiation`?**

They appear side by side in one `table` block under the Tier Design heading. The skill's math reference in anthropics/k12-teacher-skills rules out three labeled paragraph stacks. The columns are Below (Group A), At (Group B) and Above (Group C), and there are four rows:

- **Grounded in**: the prerequisite for Below, the forward standard for Above, and "—" for At.
- **Scaffolds / extension**: fragments of at most 25 words per cell.
- **Conferring move**: one specific prompt per tier.
- **Worksheet tasks**: at most 40 words per cell.

A cell may hold "—" wherever a field doesn't apply to that tier.